**Q: I'm writing a runbook for the admin who marks EFS customers in the Claude Console. Are the form's defaults safe to accept as they are?**

One default needs a check every time. Under **Eligibility list version**, the Claude Console preselects the newest version of Anthropic's Enterprise Frontier Safeguards (EFS) eligibility list. That's correct only if the customer was matched against the newest version. When the match used an older one, the admin has to select that older version.

The control applies to both ways of marking: following **Add user profile** on the User profiles page, or opening an existing profile and turning on **EFS eligible**. Have whoever ran the match pass along which list version they used, so the Organization Admin can pick it.